Claude Fable 5.2 serves demanding reasoning and long-horizon agentic work. It is also the model to move to when a team's evals on Claude Opus 5.6 still fall short at higher effort. For most workloads the recommended first pick is Claude Opus 5.6, which is designed for long-running agentic coding and knowledge work. Both models carry one caution: organizations that use zero data retention should review the data retention requirements before selecting either of them.